**Q: As supervising attorney, where do my warnings go in a `/semester-handoff` memo, and what is the incoming student told to do first?**

Your warnings go in "Professor's flags for incoming student". In the memo template of Anthropic's legal-clinic `/semester-handoff` skill, that section is added through professor review before the memo reaches the incoming student. One sample flag reads "there's a scope question here we haven't resolved — check with me in week 1."

The "First-week priorities for incoming student" list has three kinds of item. One is a specific action, such as calling the client within 48 hours of taking the case. Another is a deadline-driven task, such as reviewing, revising and filing the outgoing student's draft answer to an eviction complaint. The third is a knowledge gap to close, such as reading a memo before a status conference.